A technical lead at a logistics firm is choosing a database that three kinds of users will share: the colleague who builds the data pipelines, the programmers who write the shipment-tracking app, and an automated assistant that looks up figures without a person typing each request. He wants to know whether one product is meant for all three.

The Claude Marketplace listing for ClickHouse Cloud names those same groups. It says this fully managed analytical database is used by data engineers, developers and AI agents to query millions of rows per second. His pipeline builder falls under data engineers, his programmers under developers, and the automated assistant under AI agents. The speed of millions of rows per second is the figure the listing itself gives for queries.